Midway through a refactoring job, Amara sends her coding agent a follow-up message and discovers that its working folder is empty. In the `openshell/` demo of anthropics/claude-quickstarts, the script `on-work.sh` had logged `is in Error and cannot be stopped: deleting it, /workspace included` (or `is in Error, deleting it` on the next work item).

NVIDIA OpenShell can neither start nor stop a sandbox in `Error`, so the script deletes it. Two causes lead there, with different outcomes.

In Amara's case the sandbox's main process, `sleep infinity`, died, most likely killed by the agent, which runs as the same user. The session's next message then gets a new sandbox with an empty `/workspace`.

The other cause is `sandbox create` failing after the OpenShell gateway accepted it, as with an image that it cannot pull. That session is stuck: fix the image and create a new session.